**Claude API spans: coverage and kinds**

Claude API spans are OpenTelemetry spans (timed steps) that the Claude API emits inside Anthropic to describe what it does within a request. They cover each model run, each server-side tool such as `web_search`, each context compaction and each Managed Agents turn. The span for the request has kind SERVER, and the spans for the steps inside it have kind INTERNAL. They are available on the Claude API only and were in beta as of October 13, 2026.